**Q: Every example I see of a frontier planner with cheap workers is about web research. We mostly deal with piles of logs and documents. Is the idea any use to us?**

Yes. The orchestrator pattern in Claude Managed Agents applies to any workload where a cheap model can do the token-heavy leg while a frontier model plans and synthesizes. Document review and log triage have the same read-heavy, coverage-shaped profile as web research, and codebase sweeps share the same economics. One exception matters for documents: if the task needs frontier judgment on the raw material itself, as in subtle analysis rather than fact-finding, a cheap reader may summarize away what mattered. Narrow questions also involve too little reading to benefit.